Hassan, a security researcher, is studying the service at `https://registry.modelcontextprotocol.io` and believes he has found a flaw in the service's own code. He has a write-up ready and is unsure where to send it.

That service is the Official MCP Registry for Model Context Protocol (MCP) servers, currently in preview. A security vulnerability in the registry itself is reported by following the MCP community SECURITY.md:

```
https://github.com/modelcontextprotocol/.github/blob/main/SECURITY.md
```

Hassan should read that policy and do what it says. His case differs from finding a spam or malicious server that is merely listed in the MCP Registry. That kind of problem is reported as abuse to the underlying package registry, such as NPM, PyPI or DockerHub, and also in a GitHub issue on the registry repo whose title begins `Abuse report: `.